**The API I'm calling wants its key as a segment of the URL path. With an environment-variable credential from a Managed Agents vault, the real key never shows up there. Why?**

URL paths are never substituted. With an `environment_variable` vault credential in Claude Managed Agents, the variable named by `secret_name` holds only an opaque placeholder inside the sandbox. The real secret replaces it at egress, meaning after the request leaves the sandbox. That swap happens only on requests to the credential's allowed hosts, and only in the headers and body.

Endpoints that carry the secret in the path, such as Slack incoming-webhook URLs, can't be vaulted, so use header-based auth instead. For Slack, that means a bot token in `Authorization` via `chat.postMessage`. Allow only hosts you trust, since responses reach the sandbox unredacted and a service could echo the secret back.